**Reference note: data handling and status of Claude Managed Agents permission policies**

Permission policies control which agent toolset, MCP toolset and custom tool calls can run in Claude Managed Agents. As a sub-feature, they share the data handling status of Managed Agents as a whole.

**Zero data retention.** Managed Agents is not eligible for zero data retention (ZDR). The single exception is self-hosted Managed Agents under Legacy ZDR. A session is a stateful resource, and its transcript persists until you delete it. Removing a transcript is an action that you take.

**HIPAA.** Managed Agents is not eligible for HIPAA. The status holds for all Managed Agents sub-features, so choosing a stricter policy such as `always_ask`, where each call waits for your approval, has no effect on it.

**Endpoints covered.** Both statuses apply to three endpoints:

- `/v1/agents`
- `/v1/sessions`
- `/v1/environments`

You set permission policies in an agent's `tools` configuration when you create the agent, and you answer confirmation requests by sending events to a session. Both activities involve resources on this list.

**Release status.** Permission policies are a beta feature on every model. They're always on in the Managed Agents API, and the beta header they require is `managed-agents-2026-04-01`. Beta headers give access to experimental features and new model capabilities before they become part of the standard API.